**A vendor gave me a URL for their remote MCP server, and it isn't in Claude's Connectors Directory. How do I add it?**

Add it as a custom connector in Claude:

1. Click "Add," hover over "Custom," and select "Web."
2. Enter a name, which is what users see in the connectors list.
3. Add the remote MCP server URL and click "Continue."
4. Review the authentication settings Claude detected, change them if the server needs something different, and click "Continue."
5. Set the authentication options: Authentication, OAuth client, and Request headers if the server uses a fixed credential.
6. Click "Add," then follow the same connection process as for directory connectors.

Custom connectors can reach services Anthropic hasn't verified, so add the server only if you trust the organization behind it.